**Measuring queue waits and abandoned runner starts in Claude Code**

How often did Anthropic give up starting a runner for a session, and why? The orchestrator of Claude Code's self-hosted runner answers this, from version 2.1.328, with a count broken down by cause:

```
claude_code_self_hosted_orchestrator_sessions_given_up_total
```

A different question is whether a wait belonged to a new session or to a re-opened one. That release let the two be distinguished through an addition to the orchestrator's `/metrics`:

```
claude_code_self_hosted_orchestrator_session_queue_wait_by_reason_seconds
```